A podcast producer records panel discussions remotely and has asked a developer for a Windows tool that saves the sound. She wants everyone together on one track and each speaker separately as well.

The Zoom Video SDK Windows sample VSDK_getRawAudio captures raw PCM audio and demonstrates both cases: mixed audio of all participants and per-user audio separation. The samples guide in the Zoom plugin for Claude shows the callback for the mixed audio:

```cpp
void onMixedAudioRawDataReceived(AudioRawData* data) override {
    char* buffer = data->GetBuffer();
    int length = data->GetBufferLen();
    int sampleRate = data->GetSampleRate();  // 32000 Hz
    int channels = data->GetChannelNum();     // 1 or 2
    // Process PCM audio...
}
```

`GetBuffer()` and `GetBufferLen()` supply the samples and the buffer's length. The format comes from `GetSampleRate()`, noted as 32000 Hz, and `GetChannelNum()`, which is 1 or 2.